User profile approval is the gate for test requests when a company offers Enterprise Frontier Safeguards (EFS) to its customers on Claude Platform. Testing begins only once Anthropic has approved the company's first user profile. Two routes lead to that approval: the company can onboard its first customer, or it can use one user profile for its whole application.